"I uploaded it without saying where it should go. Did it end up in somebody's private collection?" asks a developer at a regional theater group, after publishing a box-office FAQ helper for Claude from a build script.

It did not. In the Plugins API for Claude Enterprise organizations, plugins are stored in containers called marketplaces. An upload to `POST /v1/organizations/plugins` that names no marketplace goes to the organization's library marketplace. The organization owns that marketplace, and its source is `manual`, which means its plugins are uploaded rather than synchronized from a Git repository.

No setup was needed beforehand, because the library marketplace is created the first time something is uploaded to it. If the box-office helper was the first such upload, it brought the library into existence. To find its ID, call `GET /v1/organizations/plugin_marketplaces` with an Enterprise Admin API key that has `read:plugins`.